A basic message request to the Claude API from Java uses one class for the request parameters, one for naming the model and one for the result. In the Anthropic SDK for Java these are `MessageCreateParams`, `Model` and `Message`, in that order, and all three come from the same place:

```java
import com.anthropic.models.messages.Message;
import com.anthropic.models.messages.MessageCreateParams;
import com.anthropic.models.messages.Model;
```

Their shared package is `com.anthropic.models.messages`.